**If one entry in `gatewayInternalNetworks` is bad, I figured Claude Code would skip it and use the rest. Is that how it works?**

It doesn't skip it. `gatewayInternalNetworks` is the managed setting (Claude Code v2.1.268 or later) that lists the public IPv4 blocks where `/login` may accept a cloud gateway. A single invalid entry causes `/login` to refuse new gateway sign-ins on that machine. So does a value that isn't a list of strings, such as a bare string where an array belongs.

In both cases `/login` states what the problem is, and the refusal lasts until someone corrects the value. Check that you have at most four non-overlapping CIDR blocks between `/8` and `/32`, all outside private space.